`block.text()` returns an optional text block from the content of an agent message in Claude Managed Agents. In the Anthropic Java SDK (beta), a tailing loop reaches it by checking `event.isAgentMessage()` and iterating `event.asAgentMessage().content()`. Because the value is optional, the code uses `ifPresent`, and the text block's own `.text()` supplies the string.

```java
for (var event : stream) { // Java SDK 3.3.0+
    if (event.isAgentMessage()) {
        event.asAgentMessage().content().forEach(block -> block.text().ifPresent(textBlock -> System.out.print(textBlock.text())));
    }
}
```

`stream` is the result of `client.beta().sessions().events().streamStreaming(session.id())`.